AWS's prompt caching documentation is the extra reference that Anthropic's docs give to people running Claude on Amazon Bedrock. It covers per-model minimums, failure behavior and usage-field names. The minimums in question are Claude's minimum cacheable prefix sizes, the token counts below which a prompt prefix isn't cached. Those sizes apply on every platform where a given model is available, with this pointer to AWS as an added note for Bedrock users.